When a pilot at a drone-photography business reports a missing site report, the support tool has to look at that pilot's session, whoever started it. The developer's first attempt signed in as a regular staff member and couldn't see other people's files.

The server API key of a self-hosted Claude Managed Agents server fits this job. In the Files API (in preview on self-hosted servers), that key reaches every file, as administrators do, while the `developer` and `user` roles reach only their own uploads and the files of sessions that they can read. With a Python SDK client pointed at the server and using that key:

```python
betas = ["managed-agents-2026-04-01", "self-hosted-files-2026-12-09"]

for file in client.beta.files.list(scope_id=session_id, betas=betas):
    print(file.id, file.filename, file.downloadable)
```

Agent outputs can be downloaded, but uploads can't, so the tool checks `downloadable` first.